**Finding a session's cost, raw events, and tool statistics**

To see what a session cost, read its raw events, or check statistics for each tool, open the session in the Claude Console. The panel that holds this information also shows session details, mounted resources, and activity for each thread. Alongside it are a minimap of the timeline and a transcript organized by model request. That panel is called the Inspector, and it belongs to the session viewer as redesigned on August 19, 2026.